Priya administers a Claude apps gateway. She has already written the managed settings her engineers get in the Claude Code CLI, but half the team now works in Claude Desktop's Code tab, and she wants the same rules to reach them there.

Claude Code 2.1.296 (October 9, 2026) added a `code` key to the gateway's `managed.policies[]` for this case. The key takes the same settings as the `cli` key and also applies them in Claude Desktop's Code tab, so Priya can put her existing `cli` settings under `code`. When `code` is set beside the `desktop` key, it turns on Claude Desktop's gateway mode.

The same release improved error reporting in the Code tab behind a gateway. When a session can't start, including on a machine not set up for the gateway's `code` settings, the reason shows as a reply.